**Reading content from a beta Claude message of unknown role in Python**

Indexing into a beta message's content draws a pyright report in Anthropic Python SDK v2, because one role, system, may lack that key. Narrowing by role avoids it, and `message.get("content")` is the alternative:

```python
if message["role"] != "system":
    content = message["content"]
```

The optional `content` comes from `BetaSystemMessageParam`, one member of the `BetaMessageParam` union. It is also the only member with `clear_at` and `output_config`, so a type checker won't accept those keys on user or assistant messages.